An error stating that the channel's configuration was suspended by an administrator appears to Claude Tag channel managers, the non-Owner members who set up assigned Slack channels on the Enterprise plan. While it shows, they can't save any settings for that channel, and no fresh bundle is issued to them. The cause is that the channel's own bundle, its set of credentials, domains, repository grants and plugins, was detached from the channel. The fix is to attach that bundle again.